**Q: Forking in Claude Code copies my entire conversation, so it has to cost more than starting a clean subagent, right?**

Not when the task needs that context. A fork (a subagent that inherits the conversation so far) shares the parent conversation's prompt cache, while a non-fork subagent has a separate cache of its own.

The sharing works because the fork's system prompt and tool definitions are identical to the parent's. Its first request can therefore reuse what the parent has already cached. For a task that needs the same context as the parent conversation, this reuse makes a Claude Code fork cheaper than a fresh subagent. The cost advantage is tied to that condition: it describes work where both kinds of subagent would need the same context.